The owner of a small accounting practice types a slash command to the bot that his nephew built for Zoom Team Chat, and nothing happens. His nephew looks at the server's log and sees that no request has come in from Zoom at all.

Zoom reaches a chatbot through webhooks, HTTP POST requests sent to the Bot Endpoint URL configured in Zoom Marketplace. The Team Chat webhook guide in the Zoom plugin for Claude attributes "No webhooks received" to a wrong endpoint URL, and its solution is to verify that the URL in Zoom Marketplace matches the server. The guide's example addresses are `https://abc123.ngrok.io/webhook` for development and `https://yourdomain.com/webhook` for production. The nephew opens the bot's configuration in Zoom Marketplace, compares the saved URL with his server's address, and corrects it if they differ.